An open-air cinema wants its staff assistant to check conditions for each touring venue, with the city name appearing on screen as Claude writes it instead of all at once.

The TypeScript SDK's beta `betaZodTool` helper defines such a tool for the tool runner: a name, a description, a Zod input schema, a `run` function, and `eager_input_streaming: true`. Without that flag the API buffers each tool-input parameter and delivers it in one burst at the end.

```typescript
const getWeather = betaZodTool({
  name: "get_weather",
  description: "Get current weather for a location",
  inputSchema: z.object({
    location: z.string().describe("City and state, e.g., San Francisco, CA"),
  }),
  run: async ({ location }) => `72°F and sunny in ${location}`,
  eager_input_streaming: true,
});
```

Writing the flag inside the options object works on `@anthropic-ai/sdk` 0.136.0 and later. On an older release, the cinema's developer adds it to the returned tool instead: `{ ...betaZodTool({...}), eager_input_streaming: true }`.